# Comparison: GitLab's two routes to Claude

Anthropic's case study on GitLab describes two separate ways in which the software company used Claude.

| | Anthropic API | Claude for Work (Claude Enterprise plan) |
|---|---|---|
| Purpose | Adding Claude to GitLab's product offerings | Bringing AI capabilities to GitLab's internal team members |
| Order | Integrated first | Adopted later, as use steadily expanded across the organization |

Most of the case study's detail concerns the internal route. There, salespeople used Claude to quickly generate and customize responses to RFPs (requests for proposal). Marketing staff had it generate and translate content, while technical writers relied on it to rewrite and improve documentation so that it was consistent and clear.

Technical and analytical work appeared as well. Developers built internal tools with Claude in the form of small applications and scripts, adding new automation to their workflows. Teams also uploaded reports, then asked Claude questions to draw insights from the data.

The productivity figure in the case study belongs to the internal route: GitLab saw gains of 25–50% across teams during its initial Claude for Work pilot program. Chat sharing was also part of internal use. Team members could share specific chats, and they passed links around to show colleagues what they had done, which fostered a collaborative environment around AI. Taylor McCaslin, GitLab's product lead for AI and ML tech, called the collaboration aspect "very powerful."